An export that pages through Claude Enterprise chats with the Compliance API's List chats endpoint can lose a whole page because of one chat. This happens when the API is unable to read that chat's tags, the user-set values such as a cost code that are returned in the `tags` object. The right reaction is to send the request again using backoff. The status code that signals unreadable tags is 503.